**I assume Cognition waits months before putting a new Claude model into Devin. Is that about right?**

No, the timeline Cognition described is much shorter. Walden Yan, Cognition's co-founder and CPO, told Anthropic that the company tries to implement a new Claude model in Devin as soon as it has access. A day-one switch comes with a condition. In his words, "If we're confident the model is strictly better than what we have out there, we'll usually straight swap out on day one." The immediate swap is therefore the usual case when Cognition is confident the new model beats what is already in production.